Anthropic's marketing hackathon was dedicated time for rebuilding repeatable processes and workflows with Claude Code. Field marketer Adam Ward huddled with his team there and gave an hour to the problem of keeping sales reps up to date, which he said made all the difference. That session was the start of his weekly sales digest, described in his article of August 24, 2026.